**The Claude Security GitHub Action's relay and the gateway host name**

The Claude Security GitHub Action has a relay that connects to the model gateway given in `model_base_url`. That relay reaches each IPv4 address of the gateway's host name, and private addresses are included. For this reason Anthropic's CI guide for the plugin says to use a host name whose DNS your organization controls. The gateway key, supplied through the `model_auth_token` input, goes only as a bearer token.